**How to work through a business question with SuperMe in Claude**

SuperMe is a connector for Claude. These steps follow the capabilities described in its Claude marketplace listing.

1. **Ask a business question.** According to SuperMe, the question is used to find the people with the most experience on that problem.
2. **Read the perspectives.** The listing says they arrive instantly and are grounded in the work of the people found.
3. **Compare the answers.** Check where the perspectives agree and where they differ.
4. **Go deeper.** Continue with that group, or narrow the conversation to individual profiles.

An open business question is not the only entry point. Users can also search profiles and work groups, put a question to an individual SuperMe profile, or talk to their own profile.

The connector gives Claude ten tools, grouped here by the prefix in their names:

```
ask
ask_read

people_search
people_profile_read

file_upload
file_read

work_group_list
work_group_create
work_group_update
work_group_delete
```

Two of the names begin with `ask`, two with `people_`, two with `file_` and four with `work_group_`. Work groups therefore have the largest share of the tool list, with names ending in list, create, update and delete, while the two file tools end in upload and read.